The Terminology Guide in the guideline template of the Brand Voice plugin, built by Tribe AI for Claude Cowork, sorts vocabulary into four tables. Must-Use Terms show usage, what each term replaces ("Instead Of") and an example sentence. Preferred Terms show usage guidance and an example. Avoid These Terms give a reason and an alternative to use. Never-Use Terms give only the reason the term is prohibited.